From a shell with AWS credentials in environment variables, one signed request is enough to make a Managed Agents memory store on Amazon Bedrock. curl's `--aws-sigv4` option performs the AWS SigV4 signing, `--user` passes the key pair, and the `x-amz-security-token` header carries the session token. The target is Create a Memory Store, a beta Claude API endpoint.

```bash
curl https://bedrock.$AWS_REGION.amazonaws.com/anthropic/v1/memory_stores \
    --aws-sigv4 "aws:amz:$AWS_REGION:bedrock" \
    --user "$AWS_ACCESS_KEY_ID:$AWS_SECRET_ACCESS_KEY" \
    -H "x-amz-security-token: $AWS_SESSION_TOKEN" \
    -H 'Content-Type: application/json' \
    -H 'anthropic-version: 2026-10-21' \
    -H 'anthropic-beta: managed-agents-2026-04-01' \
    -d '{"name": "User Preferences", "description": "Per-user preferences and project context."}'
```